**Stops with no token in Resumable Messages**

"Stops with no token" are responses that end without a resumption token, the value that continues a turn in the Resumable Messages beta of the Claude API (header `resumption-2026-10-08`). When the turn is unfinished and no usable token exists, three options remain: retry an earlier resuming request with its token and blocks, which works only until that token expires; start again with no token and without the turn's blocks; or send a `user` message after the complete blocks that asks Claude to continue. `end_turn` and `tool_use` stops follow separate steps.